Noor's notebook repeats the same block of client setup in a dozen cells. Each change to the system prompt means a dozen edits, and her teammates only want to call something simple with a question.

The Claude Cookbook's chief of staff example, built on the Claude Agent SDK in Python, solves this by wrapping the agent loop in `chief_of_staff_agent/agent.py`. Its `send_query()` function takes four parameters: `prompt`, `continue_conversation`, `permission_mode` and `output_style`. Everything else is set in the agent file: the system prompt, max turns, allowed tools and working directory.

```python
from chief_of_staff_agent.agent import send_query

result, messages = await send_query(
    "/budget-impact hiring 3 senior engineers",
    output_style="executive",
)
```

The function belongs to the example project, so Noor writes a similar one for her own agent. Callers vary the four parameters, for instance `permission_mode="plan"` to get a plan for approval first.